The Verification Portal is the Anthropic site where an applicant continues its Enterprise Frontier Safeguards (EFS) platform application for Amazon Bedrock. The applicant signs in to the Anthropic organization that will hold its user profiles, which identify end customers to Anthropic. It then links its AWS account, applies to be a platform, and accepts the EFS terms for customer use. After the AWS account is linked to an organization, the applicant can't unlink it on its own.